**Design note: how Claude Code's MCP commands came to report their failures**

Several Claude Code versions changed what the `claude mcp` commands do when something goes wrong. Knowing the version helps you interpret their output.

**v2.1.205: imports continue past a failure.** Earlier, the first server that failed in `claude mcp add-from-claude-desktop` stopped the import. The command now imports the remaining selected servers and prints a `Could not import <name>: <reason>` line for each one it couldn't add.

**v2.1.257: `.mcp.json` gets checked before reading.** Previously, a FIFO at that path left a command reading the project file waiting forever with no output, and a symlink to a device file such as `/dev/zero` grew memory until the process was killed. Now `claude mcp add` or `claude mcp add-json` with `--scope project`, or `claude mcp remove`, exits with `Can't read .mcp.json` when the file in the current directory isn't a regular file or exceeds 2 MiB (2097152 bytes). Delete it or replace it with an ordinary JSON file in the project-scope format, then retry.

**v2.1.283: writes that miss the file stop counting as success.** Before this version, `claude mcp add`, `claude mcp add-json`, and `claude mcp remove` reported success even when the change didn't reach `~/.claude.json`.

**v2.1.284: servers that would never load are refused.** When managed settings set `strictPluginOnlyCustomization` to `true` or to a list including `mcp`, Claude Code loads no servers from `~/.claude.json` or `.mcp.json`. Older versions saved the server and reported success anyway. Now the two add commands exit with code 1 and say that only plugin-provided servers are allowed. `claude mcp add-from-claude-desktop` gives that reason for every selected server, and `/import` gives it for each MCP server it tries while still importing the other items it found.